**How do I stop Claude Code from saving a refresh token when it signs in to our gateway through the browser?**

For a gateway or Amazon Bedrock proxy where Claude Code signs in with the browser instead of the Entra broker, change fields on the **Connection** page. Fill in **Scopes** and leave `offline_access` out of it. If **Bearer token** is set to **Access token**, also turn off **Append offline_access**. Two side effects come with this. The **Scopes** field applies to Claude Desktop as well as Claude Code, and developers have to sign in again each time their token expires.